Threshold compaction on the Claude Messages API is not limited to one pass per conversation. The beta feature (`compact-2026-01-12`, enabled by a `compact_20260112` edit) summarizes older context when input tokens reach the trigger, and a long-running conversation might go through this several times. Each summary arrives in a `compaction` block. Among them, the last block reflects the final state of the prompt: its summary replaces the content that came before it.